`sdk->getVideoHelper()` returns a valid `IZoomVideoSDKVideoHelper*` only after `sdk->initialize(params)` has run. Called earlier, it returns `nullptr`. The Zoom plugin in Anthropic's knowledge-work-plugins repository states this as a practical rule for helpers in the Zoom Video SDK for Windows, the objects that control the local user's own streams: get them after initialization.

```cpp
// CORRECT
sdk->initialize(params);
IZoomVideoSDKVideoHelper* helper = sdk->getVideoHelper();  // Valid
```